**Two things: can the MCP Governance Working Group fix a community page that someone else owns, and will it rule on a Code of Conduct incident?**

Neither is the group's decision. When a page has an owner outside the Model Context Protocol (MCP) Governance Working Group, the group proposes the change to that owner, and the owner decides whether to make it. Individual Code of Conduct incidents are out of scope and are handled elsewhere, so the group does not receive, investigate or adjudicate incident reports. Its Code of Conduct work concerns the text: it drafts and revises the content, with revisions going through working group consensus and then Core Maintainer approval.